Keeping Claude Code's Anthropic-bound client analytics off both before and after sign-in to a Claude apps gateway takes one extra step. Signing a session in to the gateway already makes Claude Code disable those analytics. For the startup analytics that come before sign-in, each device needs a value delivered through its client-side managed settings, and that value is `DISABLE_TELEMETRY`.